**Managing organization invitations through the Claude API**

Creating an invitation, listing invitations, fetching one and deleting one are each handled by a separate operation among Anthropic's Claude API organization endpoints. A POST to `/v1/organizations/invites` is Create Invite, and a GET on that same path is List Invites. A GET on `/v1/organizations/invites/{invite_id}` is Get Invite, and a DELETE on it is Delete Invite. These four operations together make up the Invites resource.